**`UserProfileExternalUserAccountStatus` (Claude API, User Profiles)**

`UserProfileExternalUserAccountStatus` is the status of an entity's account on a platform, as the platform itself states it. The entity is the end customer that a Claude API user profile represents.

```
UserProfileExternalUserAccountStatus = "active" or "suspended" or "blocked"
```

The value `suspended` applies when the platform has restricted the account and may restore it, and `blocked` applies when the platform has barred it. The status records the platform's decision only. Statuses that Anthropic itself reports for the profile, such as its status in a program, are Anthropic's decisions and do not change with it.